**Questions and answers on caching large prompts with Claude**

*Another company probably sends the same public novel to Claude. Can our requests reuse its cache entry?*
No. Prompt caches, which hold processed prompt prefixes for reuse, are never shared across organizations. Identical prompts make no difference to this rule.

*Our organization has a staging workspace and a production workspace. Do they share?*
It depends on the platform. The Claude API, Claude Platform on AWS and Microsoft Foundry keep workspaces apart, and each one builds up its own cache. On Amazon Bedrock and on Claude Models on Google Cloud (Google managed), the organization is the only isolation boundary.

*Is it reasonable to place an entire document in the prompt?*
Yes. Whole books, papers, documentation sets or podcast transcripts can be embedded so that users can question them directly. With caching, complete long-form material and its images can be included without a rise in response latency.

*How many examples can a cached prompt usefully hold?*
More than the customary one or two. Including 20+ diverse examples of high-quality answers can improve performance, and long lists of instructions and procedures suit caching as well.

*Will answers differ once caching is on?*
They will not. Caching leaves output token generation untouched, so the response matches what an uncached request would return.

*What must stay the same between calls?*
The cached section has to be identical, in both text and images, through the block that carries `cache_control`. Explicit markers must also remain in the same locations.